Release notes for a mobile banking demo are drafted by a build script that calls the Claude API through the `ant` CLI. The developer exported the workspace ID alongside the other federation variables, yet the command-line tool's token exchange doesn't carry it.

The script uses Workload Identity Federation (WIF), which trades an identity provider's JWT for a short-lived Anthropic token. Without a profile, `ant` does not pass `ANTHROPIC_WORKSPACE_ID` into that exchange. The fix is a federation profile, a named configuration file at `<config_dir>/configs/<name>.json`, with `workspace_id` set:

```json
{
  "version": "1.0",
  "authentication": {
    "type": "oidc_federation",
    "federation_rule_id": "fdrl_...",
    "identity_token": {
      "source": "file",
      "path": "/var/run/secrets/anthropic.com/token"
    }
  },
  "organization_id": "<organization UUID>",
  "workspace_id": "wrkspc_..."
}
```

Saved as `configs/production.json`, the profile is selected by setting `ANTHROPIC_PROFILE` to `production` before running `ant`.